**Rust Analyzer LSP: A Rust Language Server for Claude Code**

Rust Analyzer LSP is a plugin in the Claude plugin marketplace, where its one-line description reads "Rust language server for code intelligence and analysis". A language server is a program that analyzes source code and supplies information about it to a development tool. This plugin connects the official one for Rust, rust-analyzer, to Claude Code so that Rust projects get code intelligence and analysis there.

The engine inside the plugin is shared with other tools. According to the marketplace listing, it is the same rust-analyzer engine that VS Code, Vim, Emacs and other major editors use.

The features that the listing describes fall into three groups.

The first group concerns moving through code. Go-to-definition finds the place where an item is defined, and find-all-references finds the places where it is used. The listing describes this code navigation as comprehensive for .rs files, which are Rust source files.

The second group concerns writing and changing code. It covers intelligent code completion, refactoring operations and integrated formatting with rustfmt, the Rust code formatter.

The third group concerns finding problems. The plugin delivers real-time diagnostics from two tools: rustc, the Rust compiler, and clippy, the Rust linter.

The listing applies the phrase "IDE-quality features" to four of these capabilities, namely go-to-definition, find-all-references, code completion and diagnostics. It presents them as included examples of what the plugin delivers.